**What traffic the Agent Proxy request hook covers**

The request hook, the optional `request` executable of Claude Code's self-hosted Agent Proxy, runs on requests to hosts other than `api.anthropic.com`. Its coverage extends to any port, to IPv4 addresses, and to plain HTTP requests. The proxy decrypts every connection that the hook covers. For a tunnel on a port other than 443, the proxy assumes plain HTTP unless the client opens that tunnel with a TLS handshake.